Three challenge questions help an Agent Skill author decide whether a piece of information stays in the Skill: "Does Claude really need this explanation?", "Can I assume Claude has this information?" and "Does this paragraph justify its token cost?" They follow from the default assumption that Claude is already very smart. Under that assumption, the Skill adds only context that Claude does not already have and omits the rest.